**There's no page number on the sessions list. What goes in `page`?**

*I tried `page=2` thinking it was a counter. I'm calling Claude Managed Agents directly, no SDK.*

`page` isn't a number. Most list endpoints in Claude Managed Agents (beta) use cursor pagination, where a cursor is an opaque token that the API hands you and that you send back unchanged. Two query parameters drive it. `limit` caps how many items come back per page, and `page` takes a cursor from an earlier response, meaning its `next_page` or `prev_page` value. Your first request carries no cursor:

```
GET /v1/sessions?limit=25
GET /v1/sessions?limit=25&page=<next_page value from the first response>
```

Both requests need your API key, an `anthropic-version` header and `anthropic-beta: managed-agents-2026-04-01`. A few Claude API endpoints, such as Message Batches and Models, use a different scheme.